One scheduled job at a winery cooperative pulls every Claude report at the same hour, and the developer notices that spending numbers look nearly current while activity numbers are a day old.

Both results are normal for the Claude Enterprise Analytics API, which serves Claude Enterprise organizations and has two freshness models. Engagement and adoption endpoints (user activity, summaries, projects, skills, connectors) typically lag by 1 day. Cost and usage data is typically available within 4 hours of the usage, though it might take up to 24 hours. Separate schedules suit the two groups better than a shared one. Any backfill should begin no earlier than January 1, 2026, the first date with data.

The cost and usage endpoints apply to usage-based Enterprise plans and reflect only usage credits on seat-based plans. They are legacy but supported; new integrations should use the Usage and Cost Analytics API.